**An unanswered approval dialog in Claude Code**

If an error dismisses Claude Code's security approval dialog before the user has chosen, the pending server-managed settings from the organization stay unapplied. An interactive session with no way to display the dialog behaves identically. The question is postponed until a later session can present it, at which point Claude Code asks. In the meantime it continues with the last-approved settings.